**Message to a colleague preparing a demo**

Hi Priya,

You asked what to show the sales operations group on Thursday. Claude Managed Agents is still in beta, so say that up front. You don't have to write an app from nothing, because the `anthropics/claude-quickstarts` repository on GitHub contains three complete chat apps that run as they are:

- `managed-agents/chat-sdk` is a research analyst built with Vercel's Chat SDK.
- `managed-agents/assistant-ui` is a spreadsheet analyst built with assistant-ui.
- `managed-agents/copilot-kit-ag-ui` is a personal finance assistant built with CopilotKit and AG-UI.

My suggestion is to open with the research analyst. Its reply streams into a browser chat while a live feed lists the tool calls, so the audience watches the agent work instead of waiting for a finished answer.

Someone will ask whether it can run in Teams, since the group spends its day there. The sample ships as a browser chat, but its handler moves to Teams when you swap the Chat SDK adapter. Slack, Discord and WhatsApp are reached the same way. Be clear that this takes an adapter change and that the version on your screen is the browser one.

If people want to see numbers drawn, switch to the finance assistant. That app has custom tools that put interactive charts directly in the conversation.

The spreadsheet analyst is the third option if there is time left, and its subject is close to what this group does daily.

Good luck,
Tomas